**Q: We run plenty of Node apps behind a load balancer. After putting the Chat SDK × Managed Agents quickstart there, the browser throws a network error just when the brief should arrive. It works on localhost. Why?**

A: Your load balancer is most likely closing a quiet connection. The `/api/chat` response stays open for the whole research turn, minutes at a time. The quickstart's `src/main.ts` handles Node's side by disabling the request timeout with `requestTimeout: 0`, and the socket inactivity timeout is already off by default. A reverse proxy or load balancer in front still reaps a quiet response at its own default, often 60 seconds. Locally nothing sits in between. When you deploy, raise the proxy's idle/read timeout for the `/api/chat` route.